Create skills is the Claude Enterprise custom role capability for creating or uploading custom skills, and three more capabilities cover sharing. Share skills and plugins with org members allows sharing with specific people in the organization. Share skills with the full organization allows sharing skills with everyone at once. Share skills and plugins with groups allows sharing with a group in the organization.